**A tidy repository after a Claude agent run**

A project directory may hold stray scripts and helper files when an agentic coding session with one of Claude's latest models (Claude 4.6 and later included) ends, since these models sometimes write temporary files while iterating. Such files can improve results, so the remedy targets what stays behind rather than what gets created: tell Claude that any temporary files, scripts or helpers it made for iteration should be deleted when the task finishes. That request, instructing Claude to clean up after itself, is the cleanup instruction Anthropic suggests.